Halfway through writing his own HMAC comparison, a developer on a ski-resort trip assistant realizes that he is guessing at which bytes to hash. His Python server receives state-change notifications (webhooks) from Claude Managed Agents, and he wants to act only on real ones.

He can delete the hand-written check. The Anthropic SDK provides `client.beta.webhooks.unwrap()`, in its beta namespace, which verifies the signature and returns the parsed event. It takes the raw request body and the request headers, passed through untouched:

```python
event = client.beta.webhooks.unwrap(
    request.get_data(as_text=True),
    headers=dict(request.headers),
)
```

Here `client` is `anthropic.Anthropic()` and `request` is Flask's request object. The `whsec_` signing secret comes from the `ANTHROPIC_WEBHOOK_SIGNING_KEY` environment variable. In other languages, look up the SDK's `beta.webhooks.unwrap` binding and avoid hand-rolling verification there too.